Access Transparency activates by itself on Claude Platform and on Claude Models on Google Cloud (Anthropic managed) for organizations with Enterprise Frontier Safeguards (EFS) or Enterprise Data Controls, which is in beta on Claude Platform. The feature records views of your data by Anthropic personnel, and it starts one workspace at a time. Any of three actions triggers it for a workspace: turning on EFS, attaching a customer-managed key, or turning off Anthropic Human Review, the review of safety monitoring findings by a small Anthropic team. You can't turn it off.